**Listable containers in srt's Windows profile read grant**

Under the profile read grant of the Anthropic Sandbox Runtime (srt) on Windows, which is in alpha, every child of `%LOCALAPPDATA%` and of `%LOCALAPPDATA%\Microsoft` is treated as a container, even when the grant's list of readable directories does not name it. A sandboxed command can see the names of the files and folders directly inside such a directory but cannot read them. The reason is that an application may keep an embedded browser profile there, and the deny on that excluded path has to be reachable.